**Effort calibration for Claude Opus 5.6**

Effort calibration is the process of finding the `output_config.effort` level that suits an application's work, effort being the main control over how much the model thinks. Claude Opus 5.6 needs its own calibration, because a given level doesn't produce the amount of thinking that it produces on Claude Opus 5.5. Start at the default, `medium`. Then try several levels on the application's real tasks, with `low` among them, and compare quality, tokens, and cost per task.